Dropping from $139 USD to $47 USD per run under a Claude Opus 5.5 orchestrator also dropped mean F1 from 0.831 to 0.677 on Anthropic's internal defect-search benchmark, which used Claude Managed Agents multiagent orchestration. Other orchestrators showed the same pattern. Claude Fable 5.2 went from 0.833 ($165 USD) to 0.716 ($85 USD), and Claude Fable 5.1 went from 0.825 ($172 USD) to 0.687 ($88 USD). In each case the change was replacing Claude Sonnet 5.5 subagents with Claude Haiku 5.5 subagents.